**Q: Before I bother adding step-by-step reasoning to my SQL generator, what does Claude's output look like on a question that needs a join and a sort?**

The Claude Cookbook guide "Text to SQL with Claude" (September 23, 2024), whose Python code sets the model to `claude-sonnet-5-5`, ran a chain-of-thought prompt against a SQLite database with `employees` and `departments` tables. The question was: "What are the names and hire dates of employees in the Engineering department, ordered by their salary?"

Claude first listed its steps: join the two tables, match `employees.department_id` with `departments.id`, filter on the Engineering department, select names and hire dates, and sort by salary with `ORDER BY`. It then produced:

```sql
SELECT e.name, e.hire_date
FROM employees e
JOIN departments d ON e.department_id = d.id
WHERE d.name = 'Engineering'
ORDER BY e.salary;
```